A designer who codes keeps her terminal light during the day and dark at night, and she is tired of changing Claude Code's colors by hand. She has also collected many skills and wonders which of them are the largest.

Claude Code 2.1.111 addressed both. For colors, it added a theme option named "Auto (match terminal)", which matches the terminal's dark or light mode. She selects it from the `/theme` command.

For the second question, the `/skills` menu gained sorting by estimated token count. With the menu open, pressing `t` toggles that sort. The count is an estimate, and ordering by it lets her compare her skills by size.

```
/theme
/skills
```